After a failed attempt to connect a school's Claude organization, a lesson-planning app leaves the account marked "partially connected," and a nightly job tries to clean up whatever half-finished record might remain.

That state doesn't match how linked billing, a beta feature of Claude Platform OAuth, behaves. The record involved is called a connection: it ties a customer's Claude organization to one of the app's user profiles. When `auth.claude.com` returns a linking error, such as `access_denied` or `user_profile_already_linked`, no connection is made by that attempt, so the attempt leaves no new connection to undo.

The app should watch two places for these errors. They arrive either on its redirect URI, where the browser returns after the approval page, or in the response to the code exchange. In both cases the app records the attempt as failed.